**Q: My tool annotations and OAuth are sorted. What else does every connector have to satisfy for the Connectors Directory?**

Three requirements remain. For security, every MCP connector submitted to Claude's Connectors Directory must meet Anthropic's security standards. For documentation, it must provide clear setup and usage instructions. For privacy, local connectors must include privacy policies.

A local connector's policy must cover data collection practices, usage and storage, third-party sharing, data retention and contact information. Missing or incomplete privacy policies result in immediate rejection. Note that a local MCP server can't be submitted on its own and is distributed through the directory inside a plugin. A privacy policy URL is also among the listing materials to have ready when submitting a connector through the developer portal.